**Q: Got an API key, got a terminal. Quickest curl to list skills on the Claude API?**

Put your key in the `ANTHROPIC_API_KEY` environment variable and run this:

```bash
curl https://api.anthropic.com/v1/skills \
    -H 'anthropic-version: 2026-10-21' \
    -H "Authorization: Bearer $ANTHROPIC_API_KEY"
```

The command calls the List Skills endpoint, `GET /v1/skills`, on `api.anthropic.com`. It sends the key as a bearer token in the `Authorization` header and sets `anthropic-version` to `2026-10-21`. The double quotes around the `Authorization` header let the shell expand the variable. With no query parameters, you get up to 20 skills in the `data` array, along with a `next_page` token that is `null` when nothing further is available.